An infrastructure engineer named Tomasz keeps a pool of build machines for his game studio. When the studio decided to have Claude check pull requests automatically, he began estimating how many more machines the job would need.

With Code Review, Claude's pull request reviewer for GitHub on Team and Enterprise plans, those machines aren't involved. Each review runs on Anthropic infrastructure, in a managed environment. The reverse also holds: reviews don't run in self-hosted environments, so Tomasz can't point Code Review at one.

If the studio prefers reviews on its own machines, the matching option is Claude in its own CI, with GitHub Actions or GitLab CI/CD. That route runs on the studio's own CI runners and needs a Claude API key or cloud provider credentials.